# Worked Example: A Repeated Hello

This example follows one hypothetical case through the Early Reachability Audit, stage 2 of the attack-surface-analysis skill in the Claude Security plugin for Claude Code. Suppose a server accepts a second hello message although its protocol permits that transition only once.

**Recording both orderings.** The implemented state machine and the authentication boundary locations are written down with file:line. The required ordering for the hello is recorded with its spec section, remembered quote or intent source, and receives one label: spec-verified, spec-recalled, code-reconstructed or unconstrained.

**Keeping to the question.** The audit asks when the hello is processed and when it is permitted. That is reachability ordering rather than protocol conformance, so nothing broader is claimed about the server's compliance.

**Naming the shape.** Each state-ordering gap is classified as a missing guard, a parse before check, or an out-of-order or repeated acceptance. The second hello is a repeated acceptance.

**Testing for deliberateness.** The divergence from the written definition may be on purpose, since compatibility with non-conforming peers is common. If it looks deliberate and the intent classification hinges on evidence the code does not show, Claude is told to pause and ask the user.

**Pointing at the fix.** The finding names the smallest change that would fix the gap, such as adding the state guard. No gate or patch is designed or applied.

**Passing it along.** Suppose the path is classed unintended-early, meaning its function does not require early execution. If it is also reachable in the default configuration and unused by default functionality, it is marked as a candidate for gating in a future stage-1 run. The recorded authentication boundary and state guards enter the handoff as enforcement points for stage 3.